Cursor, the AI coding platform, treats each model release as a moment where new things become possible in its product, co-founder Michael Truell told Anthropic. His reason was that much of the capability to take action and complete whole tasks now arrives inside the models themselves. Truell added that over the 12 months before the interview, models had become capable enough to do longer and longer range work, which he called "really consequential for us."